# Worked example: a three-file project in, a report out

An engineer wants an agent to run a small script against a dataset and write up the findings. She uses Claude Managed Agents (beta) on the Claude API with the Python SDK, and her three files are already uploaded through the Files API.

## Mounting the inputs

Every file gets its own entry in the `resources` array, which she passes when creating the session. Three entries are far below the ceiling of 500 files for each session.

```python
session = client.beta.sessions.create(
    agent=agent.id,
    environment_id=environment.id,
    resources=[
        {"type": "file", "file_id": "file_abc123", "mount_path": "/data.csv"},
        {"type": "file", "file_id": "file_def456", "mount_path": "/config.json"},
        {"type": "file", "file_id": "file_ghi789", "mount_path": "/src/main.py"},
    ],
)
```

## Telling the agent where to look

Mount paths sit beneath the session's uploads directory in the sandbox. The dataset is therefore at `/mnt/session/uploads/data.csv` and not at `/data.csv`, and the script is at `/mnt/session/uploads/src/main.py`. She gives the agent those full paths and asks for the report in `/mnt/session/outputs/`.

## Fetching the report

When the session goes idle, she lists its files:

```python
files = client.beta.files.list(
    scope_id=session.id,
    betas=["managed-agents-2026-04-01"],
)
for file in files:
    print(file.id, file.filename)
```

The report is absent from the first listing. Output files can lag the idle state by a few seconds, so she pauses and runs the call again. This time the report is there, which means its upload has finished. It is the first entry in her list, so she saves it this way:

```python
content = client.files.download(files.data[0].id)
content.write_to_file("output.txt")
```